Two Zoom integrations can face different request caps, and a single integration can face different caps on different calls, because Zoom's rate limits depend on both the endpoint being called and the account involved. That claim comes from the rate-limits reference of the team-chat skill in the partner-built Zoom plugin, a Claude plugin for planning, building and debugging Zoom integrations that is kept in Anthropic's knowledge-work-plugins repository on GitHub. Its wording is: "Rate limits vary by endpoint and account."